A market-research assistant built on Claude Sonnet 5 has a dashboard alert that fires whenever reported output exceeds the configured cap. It keeps firing on requests that use server tools. Meanwhile the developer sized the cap for the visible answer alone.

Both assumptions need fixing. In the Claude API, `max_tokens` is shared by thinking and text, and Claude doesn't write beyond it, so the value must leave room for reasoning as well as the answer. In a tool loop, the limit applies afresh to every request; it isn't a total for the loop.

Server tools explain the alerts. One request that includes them can call the model several times, so `usage.output_tokens` may come out above `max_tokens`. The alert should treat that as expected for server-tool requests.